Photographers at Ingrid's agency have connected their editing workstations to Claude through Claude Desktop, and some now kick off jobs on those machines from their phones. As Team plan owner, she is weighing whether to stop that altogether or just add a check when an unfamiliar phone shows up.

Both options are in Organization settings > Capabilities and apply to the unified Claude experience, which joins chat and Cowork across web, desktop, and mobile. Turning off Computer access means that web, mobile, and scheduled tasks can't use a user's linked computer.

The lighter option is Require trusted devices. It makes users verify each new device before that device can connect to Claude on their computer remotely. With Computer access left on and this setting enabled, a photographer with a new phone verifies it first and can then connect.